**We issue tokens per workspace. Will an `org:admin` token scoped to our staging workspace manage Claude organization webhooks?**

Only if staging is your organization's default workspace. An access token with the `org:admin` scope that is scoped to any other workspace can't make a single organization webhook management request, not even a list or a get.

Any other `org:admin` token works, within the account's organization role: `developer` or `admin` to list or get endpoints, and `admin` to create, update, or delete them or to replace a signing secret. Personal keys and service account keys follow the same role rules and must be scoped to the organization. An Admin API key can make every request. Organization webhooks are in beta on the Claude API under the header `webhooks-2026-10-07`.